Cost of Revenue is part A of Step 3 (Model Operating Expenses) in Task 2 of Anthropic's initiating-coverage skill. Its first instruction is to break down the components of COGS, the cost of goods sold. Four components are listed: product costs (materials and manufacturing), shipping and logistics, service delivery costs, and other direct costs. The skill is included in the equity-research plugin of the financial-services repository on GitHub.